**Retrieving one Workspace with the Claude API**

Get Workspace is the Claude API operation that fetches a single Workspace. It belongs to the beta organization workspaces part of the API, and it uses the HTTP method GET on this route:

```
GET /v1/organizations/workspaces/{workspace_id}
```

The braces mark the only path parameter. `workspace_id` is a string, and it holds the ID of the Workspace that the caller wants back. A program therefore has to know that ID before it makes the request, and it places the ID directly in the URL as the last segment.

Two headers are defined for the operation, and both are optional. `anthropic-version` takes a string, and the example requests for Get Workspace set it to `2026-10-21`. `anthropic-beta` takes an array of `AnthropicBeta` values. Although the operation is listed as beta, its example requests send `anthropic-version` and leave `anthropic-beta` out.

The return type is a `BetaWorkspace` object. When the call succeeds, the status is HTTP 200 and the body is one JSON object describing the requested Workspace. That object identifies its own kind through a `type` field with the value `"workspace"`, so code that handles several kinds of API objects can read `type` to see that it is holding a Workspace.